A developer runs a recipe app that cleans up thousands of user-submitted recipes. Every step goes to one top-end Claude model, whether it means fixing "tbsp" abbreviations or working out why a cake recipe's proportions look wrong. She assumes that choosing a model means choosing exactly one for the whole pipeline.

Claude Platform does not require that. A multimodel strategy pairs a lower-cost model with a frontier model, meaning one of the most capable models, so that a single model no longer carries all the work. For her app, the lower-cost side could be Claude Haiku 5.5, the model suggested for the lowest latency and price. The frontier side could be Claude Fable 5.2, suggested for the highest available capability. Anthropic's guide "Optimizing for cost and intelligence" covers the strategies, measured examples and implementation options for such a pairing.